**Q: Reviewing a pull request titled "move to newer Claude model to save money." It touches one line. What should I ask the author for?**

Ask for three things, because a cost-motivated upgrade is still a migration:

1. Evidence that the target model's breaking changes were checked and handled.
2. A fresh prompt audit, meaning another review of the prompts, skills and tool descriptions.
3. A new effort sweep that starts from the new model's default effort.

Also ask for cost per completed task measured on your workload, since the upgrade may not save anything. On one coding benchmark, Claude Fable 5.2 at its default effort cost more per solved task than Claude Fable 5.1.